**How to Take an Idea from Claude to the Pega Platform with Pega Blueprint**

Pega Blueprint is an AI-powered tool for designing applications, and its connector lets Claude generate Blueprint designs during a conversation. The work runs in four steps.

1. **Describe the application.** Tell Claude what you want. Claude then calls the Blueprint tool. The connector lists only one tool, `Create_Blueprint`.

2. **Receive the full design.** The design is produced in one step. It covers five elements: the case lifecycle stages, the steps within each stage, the supporting data objects, the channels, and the personas.

3. **Review and revise in dialogue.** You can go through the result conversationally with Claude. Since a single tool call generates the design, Claude can iterate as you talk. It can refine the stages, expand the data models, or reframe the workflow, and it can regenerate the design as the conversation evolves.

4. **Carry the design forward.** The result can be taken into the Pega Platform for build.

The order of these steps shows where each kind of work happens. Describing, generating, reviewing and regenerating take place in the conversation with Claude. What the connector returns is an application design, and the Pega Platform is the place where that design is carried for build.